**I gave some pretty long, thoughtful answers in an Anthropic Interviewer session and now I'm wondering: could any of that end up published somewhere?**

It could, in certain forms. The Supplemental Anthropic Interviewer Privacy Policy, which covers participants in Anthropic research studies, surveys, and interviews, says Anthropic may publish or otherwise make available findings and responses from its research that are aggregated, de-identified, or anonymized. Responses are included in that permission, so publication is not limited to summary findings. The research in question includes work on how Anthropic's Services are used as well as AI safety research. Separately from publication, the policy also lets Anthropic share participants' data with select third parties such as external researchers or journalists.